Error handling in a Linked billing app on Claude Platform (beta) should expect two outcomes after a test user is removed and the connections they approved end. A request made with an ended connection's access token may fail with `401 authentication_error`. Otherwise, a new request that tries to bill one of those organizations is refused with `user_profile_billing_not_authorized`.